Anthropic's `ant` CLI is released from the repository `github.com/anthropics/anthropic-cli`. It is the official command-line tool for the Claude API and suits two styles of work: running inside shell scripts and interactive use. Its features include typed flags and response transforms. As with the client SDKs, a person using `ant` calls the Claude API directly, sending each request and handling each response.